**Contextual retrieval: definition**

Contextual retrieval is a technique, used with Claude, for improving the accuracy of a RAG (retrieval-augmented generation) pipeline. RAG systems split documents into smaller pieces called chunks so that the pieces can be indexed and searched. That split has a basic drawback, because each chunk loses its connection to the broader document it came from. Contextual retrieval targets exactly this loss of document context, and retrieval becomes more accurate as a result.